**Q: I've been treating Coral as the main accent in the Sunset Boulevard theme from Anthropic's theme-factory skill, with Burnt Orange as the backup. Do I have that right?**

No, the roles run the other way. Burnt Orange (`#e76f51`) is the primary accent color in Sunset Boulevard, and Coral (`#f4a261`) is the secondary warm accent. The theme file in the anthropics/skills GitHub repository, `skills/theme-factory/themes/sunset-boulevard.md`, states it in these two lines:

```markdown
- **Burnt Orange**: `#e76f51` - Primary accent color
- **Coral**: `#f4a261` - Secondary warm accent
```

The palette's two remaining colors have other roles: Warm Sand (`#e9c46a`) is for highlighting and backgrounds, while Deep Purple (`#264653`) is for dark contrast and text.